Anthropic's 2026 State of AI Agents Report argues that organizations embracing coding agents strategically are accelerating delivery timelines, optimizing engineering resources and freeing developers for higher-value architectural and problem-solving work. It also points to the split between organizations that trust agents to lead and those that use them to assist, and says this split reveals significant upside for organizations that build expertise and establish best practices early.